**`crossSessionInbound` and `isolatePeerMachines`: which value wins**

`crossSessionInbound` and `isolatePeerMachines` are Claude Code settings whose precedence changed in version 2.1.361 (January 6, 2027). The second one asks the user before Claude messages their sessions on other computers. For both, managed settings and `--settings` were made to override a repository's shared value, and `.claude/settings.local.json` became able to set that shared value aside.